# Decision Guide: Choosing a Claude API Service Accounts Call

This guide covers four operations among the Service Accounts endpoints in the beta organization part of the Claude API reference. The placeholder `{service_account_id}` stands for a service account's identifier, and `{workspace_id}` stands for a workspace's identifier.

**Which credential do you hold?** If it is an Admin API key, it will not be accepted. Every endpoint under `/v1/organizations/service_accounts` requires an OAuth access token carrying the `org:admin` scope, so settle this before picking a call.

**Do you want to see which workspaces a service account has?** Use List Workspaces For Service Account:

```
GET /v1/organizations/service_accounts/{service_account_id}/workspaces
```

**Does the account need another workspace?** Add Workspace To Service Account uses the same path with a different method:

```
POST /v1/organizations/service_accounts/{service_account_id}/workspaces
```

**Should one workspace be taken off the account?** Remove Workspace From Service Account names both the account and the workspace in its path and uses DELETE:

```
DELETE /v1/organizations/service_accounts/{service_account_id}/workspaces/{workspace_id}
```

**Is the goal to archive the account itself?** That is a separate operation, Archive Service Account, sent as a POST to a path ending in `archive`:

```
POST /v1/organizations/service_accounts/{service_account_id}/archive
```

The last two choices are easy to tell apart by their target. The DELETE request concerns one workspace of a service account, while the POST to `/archive` concerns the service account. Whichever of the four calls fits, it needs the `org:admin` OAuth access token rather than an Admin API key.